**Q: I'm reviewing tracing setup for our Anthropic Java SDK client. There's a `setPropagators` line that looks redundant, since OpenTelemetry surely comes with W3C trace context on by default. Safe to delete?**

Keep it. When OpenTelemetry for Java is built in code, it registers no propagator by default. A propagator is the component that writes trace context into request headers, and the tracing setup for the Anthropic Java SDK adds the W3C one explicitly on `OpenTelemetrySdk.builder()`:

```java
OpenTelemetrySdk.builder()
    .setTracerProvider(tracerProvider)
    .setPropagators(ContextPropagators.create(W3CTraceContextPropagator.getInstance()))
    .buildAndRegisterGlobal();
```

Here `tracerProvider` is the `SdkTracerProvider` you built earlier. Setting the tracer provider doesn't supply a propagator, so deleting the line would leave this OpenTelemetry instance without one.